Lucía, a backend developer at a travel agency, uses Claude Code with Claude Sonnet 4.6 through her company's LLM gateway. A request comes back as a `400` that complains about the word `adaptive`, and the gateway team says the model build behind the gateway won't be refreshed this week.

The error comes from adaptive reasoning, which Claude Code requests with the body field `thinking: {"type": "adaptive"}`. When the upstream model build, the one the gateway forwards to, doesn't accept that field, the result is a `400` naming the `thinking` field or the `adaptive` tag. The fix is to upgrade the upstream.

Because Lucía is on Sonnet 4.6, she has a second option. On Opus 4.6 and Sonnet 4.6, developers can set this variable instead:

```bash
export CLAUDE_CODE_DISABLE_ADAPTIVE_THINKING=1
```

For colleagues on other models, upgrading the upstream is the remedy.